"Am I allowed to reorder these?" wonders the developer of a wedding planning assistant. Claude has requested three venue availability checks and one deposit payment in the same response, and the developer fears that breaking the listed order violates some rule.

The Claude API prescribes no execution order for several `tool_use` blocks (tool requests) in one response. The developer decides. Calls can run concurrently with `asyncio.gather` in Python or `Promise.all` in JavaScript, sequentially in the order they appear, or in any mix that suits the tools. Here the three checks can run together and the payment afterward.

Two tools are stricter. When Claude returns several calls of the computer use tool or the browser use tool in one turn, they must run sequentially, in the order they appear, stopping at the first failure.